**Q: Does Atlassian Forge Skills only help with writing code, or does it cover starting and shipping an app too? My understanding is that it handles both ends.**

Your understanding is right. According to its Claude marketplace listing, the Atlassian Forge Skills plugin covers both scaffolding Forge apps and deploying them. Scaffolding here means setting up the starting structure of a new app. The listing names three things under that heading: the `forge create` command, templates, and dev spaces. Someone beginning an Atlassian Forge app and someone getting one deployed are both within the plugin's stated scope.